While tidying her Claude Code plugin, Amara renamed a folder. Now the **Errors** tab of `/plugin` shows this:

```text
commands path not found
```

The message follows the pattern `<component> path not found: <path>`. It means a component path in the plugin's manifest, `.claude-plugin/plugin.json`, points at nothing. Entries such as `commands`, `skills`, `agents`, or `hooks` can cause it. In Amara's case, the `commands` entry still names the old folder.

Two fixes are available: correct the path in the manifest so it names a location that exists, or create the directory the manifest refers to. After either one, she runs `/reload-plugins` in the session to apply the change and looks at the **Errors** tab again.